A hotel chain's analytics script sends guest reviews to Claude one at a time. The report is due only weekly, so the developer would happily trade speed for a smaller bill.

The Message Batches API processes requests asynchronously at 50% of standard prices. In the Anthropic Python SDK the workflow has four steps: prepare, submit, poll and collect.

```python
# 1. Prepare
requests = [
    Request(
        custom_id=f"review-{i}",
        params=MessageCreateParamsNonStreaming(
            model="claude-opus-5-6",
            max_tokens=16000,
            messages=[{"role": "user", "content": f"Summarize: {text}"}]
        )
    )
    for i, text in enumerate(reviews)
]

# 2. Submit
batch = client.messages.batches.create(requests=requests)

# 3. Poll
while True:
    batch = client.messages.batches.retrieve(batch.id)
    if batch.processing_status == "ended":
        break
    time.sleep(10)

# 4. Collect
for result in client.messages.batches.results(batch.id):
    print(result.custom_id, result.result.type)
```

She first turns each review into a `Request` object. `create` submits the list, `retrieve` reports progress until the status is `"ended"`, and iterating `results` then yields the outcome for each review.